**Q: During Saturday's tracing backend maintenance, I plan to disable our Claude OpenTelemetry destination so the spans queue up, then flip it back on. Good plan?**

They won't queue. A destination is where the Claude API sends the spans for your Messages API requests and Managed Agents sessions. For as long as it is disabled, the API drops the spans meant for it, and enabling it again doesn't backfill them. Your backend would have a permanent gap for the whole disabled period.

The same is true when the API disables a destination on its own, after a `3xx` redirect or 24 hours of nothing but failed deliveries.

Once you click **Enable** on the destination's page in the Claude Console, export starts again within about a minute.